Zendesk MCP Bridge, a Claude plugin for Zendesk Support, includes seven help center tools that share the prefix `C_helpcenter_`. Four of the names concern articles (create, list, show and update), one concerns categories, one concerns sections, and one concerns updating a translation.

```
C_helpcenter_createArticle
C_helpcenter_listArticles
C_helpcenter_listCategories
C_helpcenter_listSections
C_helpcenter_showArticle
C_helpcenter_updateArticle
C_helpcenter_updateTranslation
```